Agent Skills and MCP solve different problems, according to Anthropic. MCP, a standard for agent connectivity, uses servers that connect an agent to external tools and data. Agent Skills, folders of instructions, scripts and resources built around a SKILL.md file, give the agent the procedural knowledge to use those connections well. The two work together. Anthropic's example is a competitive analysis skill that might coordinate web search, internal databases via MCP, Slack message history and Notion pages to synthesize a comprehensive report.